**Some of our MCP tools are slow. If I deploy an edit to the Claude Enterprise MCP tunnel mid-call, does the call just get dropped?**

Not right away. Applying a change to a running tunnel stack is meant to interrupt as few calls as possible. When a tunnel client begins stopping, it refuses new requests but lets calls that are already open run for up to 60 seconds so they can end.

If your tools routinely need longer than that and you deploy with Helm, look at the Helm upgrade options, which cover giving open calls more time. Those options also cover what to do when you have lost the chart digest. On Docker Compose, recreate the proxy and tunnel client containers together, because restarting the proxy alone can cut open calls.